**Two headaches with our Zoom Cobrowse SDK build: sessions sometimes won't connect, and I don't know what to do when the customer reloads the page. Where does the Zoom plugin's skill send me for these?**

The zoom-cobrowse-sdk skill, in the partner-built Zoom plugin of the anthropics/knowledge-work-plugins repository, treats those as separate use cases. For debugging session connection issues, it points to three places: the common-issues guide (`troubleshooting/common-issues.md`), the error-code guide (`troubleshooting/error-codes.md`) and the `session_error` event, covered in `examples/session-events.md`. For page refreshes, it points to the auto-reconnection example (`examples/auto-reconnection.md`) and to the session-recovery part of its session lifecycle guide (`concepts/session-lifecycle.md`).